**Q: One of my guys forgets to clock out about once a month. If I use the payroll skill in Anthropic's Small Business plugin, I figure the sheet will tell me that his gross pay leaves that shift out. Is that how it works?**

Yes, that is what the payroll-prep skill instructs. When a shift has unknown hours, the skill tells Claude to say on the run sheet what the person's gross pay excludes. Its sample flags a clock-in at 6:40 AM with no clock-out, notes "Hours unknown," and adds "Gross above excludes that shift." The reason given is that without such a note the gross figure reads as final, and the owner approves an incomplete check.